`/draft-content` is the command that triggers the draft-content skill in Anthropic's marketing plugin, published in the anthropics/knowledge-work-plugins repository on GitHub. The skill's frontmatter gives a hint for what to type after the command:

```yaml
name: draft-content
argument-hint: "<content type and topic>"
```

Running the command is one of two triggers. The skill also applies when the user simply asks to draft, write or create marketing content.